Corporate trainer Benedikt builds a presentation in Claude Desktop on third-party (3P) and wants a clip to play on one slide. IT allowed `player.vimeo.com`, but the clip still won't run on the office network.

Playing videos on slides, in Claude Desktop 20.3155.0 or later with `artifactsEnabled` set to `true`, needs these hosts on the perimeter firewall: `www.youtube-nocookie.com`, `player.vimeo.com`, `www.loom.com`, and `drive.google.com`. It also needs the hosts that each of these sites serves its videos from, which is the part that Benedikt's IT team missed.

The sites choose those video hosts themselves, and Anthropic has no list of them. The firewall team therefore has to determine which hosts the site uses for its videos and allow them in addition to the named hostnames.